An IT administrator gets a ticket from a developer: on Windows, continuing a saved Claude Code conversation keeps failing with `Windows reported an error (EBADF) when Claude Code read this session's transcript file`. The company's laptops run security and endpoint-management tools, the sort of software that can intercept file reads and cause this failure.

The first fix is to exclude the folder holding Claude Code's session transcripts from any software that scans or intercepts file reads, including encryption tools. By default the transcripts are under:

```text
%USERPROFILE%\.claude\projects
```

If `CLAUDE_CONFIG_DIR` is set, they are under the directory it names. Where an exclusion can't be added, the administrator can put Claude Code on that software's list of allowed applications. The developer then resumes the session again.